The Batch API takes 50% off a Claude model's base price. Base prices are quoted per million tokens (MTok):

- Claude Fable 5.2: $8 input, $40 output
- Claude Opus 5.6: $4 input, $20 output
- Claude Sonnet 5.6: $2 input, $10 output
- Claude Haiku 5.5: from $0.10 input, from $0.50 output

A batched Claude Opus 5.6 request therefore works out to $2 per input MTok and $10 per output MTok.